**Q: We just wrapped up a BigQuery analysis with Claude and it went well! How should I word the request to turn it into an Agent Skill?**

Ask the same instance you worked with (Claude A, the one that helps author the Skill), point at the pattern you just used, and name the pieces you want captured. For example:

```text
Create a Skill that captures this BigQuery analysis pattern we just used. Include the table schemas, naming conventions, and the rule about filtering test accounts.
```

The first sentence identifies the finished task as the pattern to capture. The second lists three things to include: schemas, naming conventions and the test-account filter. Claude responds with properly structured `SKILL.md` content, covering both frontmatter and body, and you need no special system prompt to get it.